Clearing the descriptive text of a Claude Managed Agents memory store on Amazon Bedrock takes an empty string, while replacing it takes new text of at most 1,024 characters. Both changes go through the same optional field, typed as string or null, in the body of the beta Update a Memory Store request. Memory stores are containers that hold agent memories under a name. The field is `description`, and this body clears it:

```json
{"description": ""}
```